An engineering manager whose team filed a bug and a notebook pitch last week asks how long they should expect to wait, and where a quick question would get answered sooner.

The Issue & Contribution Guidelines for Claude Cookbooks (anthropics/claude-cookbooks on GitHub) set expectations by type of submission. For bug reports, the maintainers aim to triage within a few days; triage means labeling and categorizing the issue, and the timing is stated as an aim. Proposals are reviewed periodically, and complex proposals may take longer, so the notebook pitch has no fixed date. For questions, the guidelines advise considering Discord for faster community responses. If the team later opens a pull request (PR), the review process for it is described in the repository's CONTRIBUTING.md file.